An operator with command-line access to a cluster or host can stop a Claude Enterprise MCP tunnel stack and delete its credentials, and must do so for each install. That covers only half of the job. The connectors are removed and the tunnel is archived in claude.ai, where an Owner or Primary Owner does the work. Together these actions make up removing the tunnel, which is permanent. Left unremoved, a tunnel keeps a running stack, with its tokens and certificate authority (CA) still stored on the cluster or host.